A template downloaded from elsewhere, a file sent by a vendor, or a data import can hold more than numbers and formulas. Any of these external files may carry hidden instructions meant to trick Claude into actions the user never intended. These prompt injections are a known risk for Claude for Excel, and its confirmations for risky operations deserve especially careful review when such a file is open.